**Q: My university keeps mentioning some Claude product for schools. Do I install it myself, or does someone else handle that?**

The product you're hearing about is Claude for Education, an Anthropic offering used at universities. The setup side is handled by people who hold Owner or Admin roles. The Claude Help Center reflects that split: it has an article titled "Get started with Claude for Education at your university (for Owners/Admins)" aimed at the people setting it up, and a separate one, "Use Claude for Education at your university," about using it. If you aren't an Owner or Admin, the usage article is the one that applies to you, and setup belongs with your university's Owners or Admins.